# How to fit bar-prep-questions into a study week

`/law-student:bar-prep-questions` is a skill in the law-student plugin of Anthropic's claude-for-legal repository. It produces multiple-choice questions and essay prompts for bar study. These steps follow what the skill instructs Claude to do.

1. **Keep your prep course at the center.** The skill calls itself supplemental drilling. It does not replace a bar prep course, and it notes that commercial courses have the full curriculum.

2. **Let your schedule steer the questions.** If you have a study schedule, Claude is told to weight questions toward what that schedule lists for the current week. The purpose is to drill material while it is fresh.

3. **Read the pattern report after a multiple-choice session.** Claude is to keep a running tally of three things: the subjects, the sub-topics and the wrong-answer traps behind your misses. When misses cluster, it should say so and propose a narrower drill. The skill's own example is: "You missed 3 of 5 Evidence questions, all on hearsay exceptions. That's a pattern. Let's drill hearsay specifically."

4. **Pick an essay subject, or let your weak areas pick it.** Essay mode accepts either route. The one constraint is that the subject has to be tested on the exam you are taking.

5. **Cover the whole exam.** Weighting toward this week's topics or toward a weak sub-topic is not a forecast of what will be asked. The skill lists predicting the bar exam among the things it does not do, and adds: "Nobody can. Study everything."